**Using a GitHub App with Claude Desktop's local GitHub connector**

A GitHub App can replace an OAuth app for the local GitHub connector in Claude Desktop on third-party inference. Its client ID goes in the `clientId` field of the `managedMcpServers` entry:

```json
{
  "name": "GitHub",
  "server": "github",
  "clientId": "GITHUB_APP_CLIENT_ID"
}
```

Permissions are taken from the app's own registration, so any `scope` value in the entry is ignored. The GitHub App also has to be installed wherever users need access.